Workload Identity Federation for Claude Code Action, which swaps a workflow's GitHub OIDC token for a short-lived Anthropic access token, starts with a one-time setup in the Claude Console. It requires admin access to the Anthropic organization and is found under Settings → Workload identity. The first step registers an issuer for GitHub Actions with these values:

- Issuer URL: `https://token.actions.githubusercontent.com`
- JWKS source: `discovery`